# How to test a Claude Code plugin together with its dependency

A plugin dependency in Claude Code is another plugin that yours relies on, for example one whose MCP server or skill it calls. When you are writing both at once, you can load them from disk.

**1. Load both directories.** From your shell, start Claude Code with one `--plugin-dir` flag per plugin:

```bash
claude --plugin-dir ./my-dependency --plugin-dir ./my-plugin
```

The local copy satisfies your plugin's dependency entry, so you can skip installing the dependency from its marketplace.

**2. Leave the manifests as they are.** A version constraint, meaning a semantic-version range such as `~2.1.0`, isn't checked against a local copy, so the dependency's local `plugin.json` can omit `version`. A dependency entry that names a marketplace also matches the local copy, provided you run Claude Code v2.1.242 or later.

**3. Shorten the command if the plugins share a parent folder.** On Claude Code v2.1.265 or later, pass that folder to `--plugin-dir` a single time. Claude Code loads it as a folder of plugins when the folder isn't a plugin itself.

**4. Keep the local copy present and enabled.** Until the dependency is installed from its marketplace, your plugin stops loading without it. Disabling the local copy gets your plugin disabled at the next plugin load, with an error ending `is disabled — enable it or remove the dependency`. If that error names the dependency as `<name>@inline`, it means the `--plugin-dir` copy. Starting a session without the dependency's flag produces a different error, which reports the dependency as not installed. Pass the flag again or install the dependency from its marketplace.